Three roof layouts are being computed for a solar installer's quote, and each one finishes at a different time. The developer needs to know when the program may exit.

Async tools on the Claude Messages API let the program answer each slow call with `"status": "running"` and send a late result, a second `tool_result` for the same call, afterwards. Claude can end its turn while calls still run, so the exit test is that no call is running. Until then, repeat:

1. Wait until a running call has a result to send. No `wait` call needs an answer at this point.
2. Send a `user` message with the late results.
3. Handle Claude's response, which can call tools or end the turn again.

The API doesn't report which calls are running, so the program tracks them itself and sets its own limit on the wait.